`workflow_run.status_idle` is the Claude Managed Agents (beta) event reporting that a dynamic workflow run was paused; `idle` is the name of that paused state. Reaching the session budget, the cap on a session's spend, is one example of a cause. The payload carries `workflow_run_id` and gives no reason for the pause. A pause that follows an interrupt might not send this event.